A solo advisor keeps noticing that his reviews drift toward investment returns, while college savings and insurance get forgotten until the client is walking out. He wants a fixed list of planning topics to look over before each meeting.

The template behind the `/pre-meeting` skill in Anthropic's Claude for Financial Advisors plugin, which builds a client review prep document, includes one. Its Planning Opportunities section is a checklist of seven items:

1. Rebalance
2. Tax-loss harvesting
3. Roth conversion
4. RMD / QCD planning (required minimum distributions and qualified charitable distributions), if applicable
5. 529 funding
6. Beneficiary and estate document review
7. Insurance / liability gaps

Each item appears as an unticked box with room for what the data shows. The plugin organizes the information, and the advisor still exercises judgment and gives the advice.